For several weeks, Kenji has been commenting on incoming Model Context Protocol (MCP) issues to point out duplicates, then waiting for someone else to sort them. He would like the permissions to triage issues himself.

The role that fits is Member, on the contributor ladder that SEP-2148 (created on 2026-01-15) defined. A Member is an established, active contributor. The role brings GitHub organization membership, triage rights, and eligibility to lead a Working Group or Interest Group. Merge rights are a privilege of the Maintainer role further up.

The minimum timeline for Member is 2-3 months of meaningful contributions. That period is a floor and not a promise, because advancement is discretionary and may take longer. Kenji's next step is to keep contributing steadily through that time. SEP-2148 is Final and preserved as a record of the accepted design, so it omits later changes.